**If I trust my DCF, will the initiating-coverage skill let that stand as the whole valuation with one target number?**

It won't. The overall quality checks in Task 3 of the initiating-coverage skill (anthropics/financial-services repository) require at least two valuation methods, with a discounted cash flow (DCF) analysis plus comparable companies as the minimum. The weighting across methods must be explained and appropriate. The result has to come as a low/base/high valuation range, not just a point estimate, and Bull, Base and Bear scenarios must be analyzed. Two further items complete the list: the sanity checks have to be performed, and every assumption must be documented with its rationale.